**Guidelines for one language or directory in Claude Code**

A guideline that applies to a single language or directory does not need to sit in CLAUDE.md, whose scope is the entire project, and it is not task-specific content like a skill, which loads when invoked or relevant. Claude Code can load such a guideline only while Claude is working with matching files, which saves context. To get that, put it in a `.claude/rules/` file with `paths` frontmatter. Rules files can also load every session.